**What's actually in the Sales plugin for Claude Cowork? Just email templates?**

It covers more than outreach. The Sales plugin for Claude Cowork helps with prospecting, crafting outreach, building deal strategy, preparing for calls, managing a pipeline, and writing personalized messaging that moves deals forward. For pipeline work, it ships with the `/pipeline-review` skill and other forecast-hygiene skills that come already structured to score opportunities and call out risk. It also includes `/call-prep` for getting ready for sales calls. These skills are meant as a starting point that you customize with your own practices. If an admin manages plugins at your company, the Sales plugin may not be available to you yet.